Adding more agents to a vulnerability scan does not keep paying off. One team said, "We initially tried to just horizontally scale and send more agents, but saw limiting returns." Another raised its number of focus areas and parallel agents and received "tons of issues" that were mostly duplicates of each other. The recommended design splits the system first by component, endpoint or attack surface, hands the partitions to parallel agents, and ends with a system-level pass informed by their findings. Anthropic describes it in the May 2026 guide "Using LLMs to secure source code."